Rania builds an agent on the Claude API that reconciles supplier invoices. Each lookup returns a thick bundle of records, and every bundle lands in the conversation before Claude can decide what to fetch next. The context fills up with fields nobody needs.

Programmatic Tool Calling (PTC) is designed for this. With PTC, Claude writes code that calls the tools and processes their results inside the code execution environment, instead of routing each tool invocation back through the model. It has two main strengths. It dramatically reduces context consumption when the data is large and rich in metadata, and it optimizes workflows with sequential dependencies, where a later call relies on an earlier result. Rania's agent has both traits. PTC fits provided her tools are safe to run repeatedly without a person overseeing each call.